**Five mistaken beliefs about MCP servers in self-hosted Claude Managed Agents**

Model Context Protocol (MCP) servers give agents tools in systems such as an issue tracker. These assumptions about them are wrong.

*"Internal tools call for an MCP tunnel."* The self-hosted server opens its MCP connections from inside your network, so agents use internal tools without a tunnel. It connects only to hosts on your allowlist, the `mcp.allowed_hostnames` setting. Tools reachable only from your network are one reason to use MCP servers, and letting agents read or update data in a team's service is the other.

*"Allowing a hostname allows everything beneath it."* An entry matches exactly one name. With `mcp.example.com` listed, `eu.mcp.example.com` stays off limits. Ports work the opposite way: an entry with no port lets anyone who can save an agent aim it at any port on the host. Write `mcp.example.com:443` when the host runs other services.

*"If the agent saved, its tools will be there."* By default, an allowed hostname is reached only at a public address. When the name resolves to private addresses alone, the save goes through and the MCP tools are missing.

*"Plain HTTP is fine inside our own network."* The URL given to the agent must use HTTPS. A loopback address is the single exception, so an internal hostname still needs HTTPS.

*"Access is something you switch on yourself."* You request self-hosted Claude Managed Agents through your Anthropic account team. If your Claude Console organization already has access, sign in to the Claude Console and switch to that organization.